**Q: If I flip the Claude in Chrome "Enabled by default" switch in VS Code, does it cover the Claude Code sessions I run in the editor? And would Claude then act in my browser without checking with me?**

It covers them, and they keep asking you first. Claude Code 2.1.287 (October 1, 2026) changed the Claude in Chrome "Enabled by default" switch in VS Code so that it also connects the editor's own sessions. The change was about connecting those sessions, and it did not remove the permission step: the editor's sessions still ask before browser actions.